# Architecture review minutes: WAG for the incident-summary agents

**Topic:** connecting two Claude Managed Agents agents to an MCP server with workload authorization grants (WAG), which let an agent call an OAuth-protected server as itself through a `wag` credential stored in a vault.

**1. Platform status.** The group noted that WAG is available by request on the Claude API in beta, under the `managed-agents-2026-04-01` header. It has no zero data retention (ZDR) eligibility, apart from self-hosted Managed Agents under Legacy ZDR. Because sessions are stateful, a transcript stays until someone deletes it.

**2. Server readiness.** WAG requires an MCP server that supports it. For a third-party server, its documentation is the place to confirm this; for a server the team operates, the team would have to make it accept the grants. Each agent must also declare the server among its MCP servers. *Action: confirm support and check both agent definitions.*

**3. Who runs the setup.** The agents run in a workspace other than the Default Workspace, so the engineer needs the Workspace Developer role there to create vaults and credentials. In the Default Workspace, the `developer` organization role would have supplied that permission. A proposal to use an Admin API key was dropped, since such keys are not supported. The remaining options are CLI sign-in, Workload Identity Federation, or a Developer API key. *Decision: Developer API key.*

**4. Breadth of access.** While registering the organization's issuer URL, the server may ask for agent IDs or a workspace ID. A workspace ID names the workspace where sessions run and admits all current and future agents in it. Agent IDs must include every agent that calls the server in the multiagent session, while an inline agent uses the identity of the session's agent. *Decision: agent IDs, if the server offers the choice.*